**Finding out why the trial delivery failed**

On call at a video streaming startup, Aiden sees that a trial delivery from Anthropic to the trace receiver failed. He has to decide whether to page the person who owns the receiver or the person who owns the network.

The reason is in the response of the Claude API's telemetry destination test, `POST /v1/organizations/telemetry_destinations/{destination_id}/test`. When `result.type` is `failure`, the string `result.error` describes why the test span was not delivered, and it includes the HTTP status code when the destination returned one. Examples are:

- `HTTP error (status 403)`
- `timeout`
- `TLS failure`

A message with a status code tells Aiden that the destination did return an HTTP status. The string has the same form as the destination's `delivery_health.last_error`, so any display code that his team wrote for that field suits this one too.